**Does a fixed recap cover the chat next to it?**

It doesn't. A meeting tool might generate a summary from instructions that only the developer wrote, and also provide an open chat where customers ask Claude for whatever they like and get it. The summary feature limits instructions, and the chat limits nothing. Claude Platform therefore has you evaluate the two one at a time: the fixed recap comes out as a non-promptable offering and the open chat as a promptable offering, although both ship in the same product.